A team that wants Claude Code's plan files kept inside its repository can set that once for everyone. In the shared `.claude/settings.json`, committed at the repository's top level, it gives a relative path such as `./plans` to the key that controls the plan file location. That key is `plansDirectory`, written as `"plansDirectory": "./plans"` alongside other top-level keys like `permissions`, `hooks` and `sandbox`.